SEP-1036, the Model Context Protocol (MCP) proposal created on 2025-07-22, names payment and subscription flows among its motivations for URL mode elicitation. Financial transactions require PCI compliance and secure payment processing, and in-band data collection, such as a form rendered by the MCP client, cannot achieve these. URL mode instead directs the user to a trusted URL in the browser, so the payment interaction bypasses the MCP client. The proposal is Final and preserved as a record of the accepted design, while the current specification is authoritative.